**Q: I assumed the 3-statement-model skill has Claude add margins and credit ratios to every model it fills out. Is that how it works?**

A: No, both analyses are conditional. Under the 3-statement-model skill in Anthropic's anthropics/financial-services repository, Claude performs margin analysis only if the user prompts for it or the template explicitly requires it, and the same rule governs credit analysis. With no prompt and no template requirement, the instruction is to skip them. When they are called for, each has an assigned place: profitability margins are calculated and displayed on the Income Statement (IS) tab, and credit and leverage metrics go on the Balance Sheet (BS) tab. A user who wants either one in a template that doesn't demand it should ask for it.